The IPGeolocation.io MCP Server, the official MCP server from ipgeolocation.io in the Claude marketplace, has three tools for IP security and abuse contacts. They are `check_security`, `bulk_security_check` and `get_abuse_contact`. The first two belong to the IP security area, and the third handles abuse contact lookup.